"Flag anything you're not confident about" is a line that can be added to a prompt asking Claude Cowork for a PRD (product requirements document). It asks Cowork to mark the uncertain parts of its draft. The user then knows where to look first when reviewing. This is useful because Cowork fills gaps with reasonable guesses, and those need checking before the PRD goes to design review.